A game studio exposes its build-status MCP server to Claude through an MCP tunnel in Claude Enterprise, running on Docker Compose. After a producer asks Claude to use a build tool, the engineer finds `202` in the log where she expected `200` and wonders whether to start debugging.

She can leave it alone. `mcp-proxy`, the tunnel stack's proxy, records the MCP server's response in the `status` field of its `request completed` lines, and both `200` and `202` mean that the tunnel works. She reads the lines within 2 minutes of the call:

```bash
docker compose logs --since 2m mcp-proxy | grep "request completed"
```

Two details make the result count. The line must show the connector's hostname in `request_host`, where the connector is the server's entry in claude.ai. The successful status must also appear at the time of the request, so that it corresponds to the producer's call.